Two products of a measured latency search on a Claude API workload need a home in the final report. One is the view across every configuration, meaning every combination of model, effort and thinking, presented as either a plot or a table and placed beneath the results. The other is the options table of levers looked at, which stands as the account of what was tried. Both fit into an existing outline, the latency-optimization guide's "What to hand back" skeleton.